Rafael, a DevOps lead, denied Claude Code's web fetch tool for his team. A week later he watched a session download a file from an arbitrary site with `curl`, because shell commands were still permitted.

Permission rules and sandboxing work at different layers, and the second layer is what Rafael is missing. Sandboxing in Claude Code is filesystem and network isolation at the operating-system level, with domain allowlists. An administrator turns it on across the organization through managed settings, the policy that takes precedence over developers' local configuration.

Two keys drive it. `sandbox.enabled` turns sandboxing on, and `sandbox.network.allowedDomains` holds the allowlist of domains. With them, Bash sandboxing can limit which hosts commands such as `curl` and `wget` reach. Rafael keeps one limit in mind when he explains the change to his team: Bash sandboxing isn't a security boundary.